# How to install a plugin on the remote machine for Claude Desktop SSH sessions

Claude Desktop copies plugins to the remote machine of an SSH session, but it can omit their hooks, the parts of a plugin that run commands. It does so, for example, when Windows runs on your computer or on the remote machine. Omitted hooks don't run in SSH sessions. Installing the plugin directly on the remote machine is one way to make them run.

This procedure suits plugins that don't come from your organization and whose hooks your organization doesn't rely on to block actions. If your organization limits hooks, skip it and ask your administrator to add the hook to managed settings.

1. **Open a terminal on the remote machine.** For a host that you reach as `devbox`, run this on your computer:

   ```bash
   ssh devbox
   ```

2. **See whether the terminal finds the `claude` command.** It may not, even after SSH sessions have already run on this machine. Desktop installs its own Claude Code there, and that copy isn't on your `PATH`. If the command is missing, install Claude Code on the remote machine before going further.

3. **Install the plugin in that terminal.** Take it from the same plugin marketplace that you used on your computer.

4. **Start a new session** in Claude Desktop on that SSH connection.

5. **Check that the hook runs.** Do something in the new session that should trigger the hook, and confirm that it takes effect.